A member of a Claude Enterprise organization uploads a quarterly report. If the organization uses Inference hooks, has turned on **Check files**, and a file check covers this upload, its AI security server is asked first: the report hasn't been stored and Claude hasn't received it. The server's single allow or deny verdict decides what happens to that upload. The request that asks the question is called a file frame, and it belongs to file checks, a beta feature.